Damiano Bolzoni, co-founder and CTO of the cybersecurity company Kai, described what engineers get from Kai's Claude-based platform. "Engineers do not receive a vulnerability report and a problem to solve," he said. In the case of application security (AppSec) findings, he explained, what reaches them is commit-ready fixes, with the analysis of dependencies already finished. The work left over for people was, in his words, "the work that actually requires human judgment."